**Q: So the Claude for Financial Services agents can post entries to our ledger and approve onboarding by themselves, correct?**

No. According to the README of `anthropics/financial-services`, the agents do not post to a ledger, approve onboarding, make investment recommendations, execute transactions or bind risk. They draft analyst work product (models, memos, research notes, reconciliations) for a qualified professional to review, and "every output is staged for human sign-off." The README also states that nothing in the repository constitutes investment, legal, tax or accounting advice. It places two responsibilities on you as the user: verifying outputs, and complying with the laws and regulations that apply to your firm.